**I need exact model IDs for an allowlist. Which ones can run Agent Skills?**

Twenty model IDs support Agent Skills:

- **Fable:** `claude-fable-5-2`, `claude-fable-5-1`, `claude-fable-5`
- **Mythos:** `claude-mythos-5-2`, `claude-mythos-5-1`, `claude-mythos-5`, `claude-mythos-preview`
- **Opus:** `claude-opus-5-6`, `claude-opus-5-5`, `claude-opus-5`, `claude-opus-4-8`, `claude-opus-4-7`, `claude-opus-4-6`, `claude-opus-4-5-20251101`
- **Sonnet:** `claude-sonnet-5-6`, `claude-sonnet-5-5`, `claude-sonnet-5`, `claude-sonnet-4-6`
- **Haiku:** `claude-haiku-5-5`, `claude-haiku-4-5-20251001`

Copy the IDs exactly as written. Two of them, `claude-opus-4-5-20251101` and `claude-haiku-4-5-20251001`, carry a date suffix, and the other eighteen don't. Support covers all five model families, so an allowlist for Agent Skills can include Haiku and Sonnet models as well as Fable, Mythos, and Opus.